**I saw Sweetgreen mentioned alongside Fountain and Claude. Is Sweetgreen one of the companies using it?**

Yes. Anthropic's case study on Fountain, a frontline workforce management platform, names Sweetgreen and Clear among Fountain's customers. The collaboration between Fountain and Anthropic lets those customers, and others, apply Claude to three jobs: automating high-volume hiring, streamlining onboarding, and improving retention of their frontline workers. Sweetgreen and Clear appear in the case study as customers of Fountain, whose partnership with Anthropic gives them these Claude capabilities.